After Claude replies in the Code tab of Claude Desktop, the app can propose what to ask next, but that suggestion is a prompt and not a code completion. Code work in Desktop happens through conversation and through explicit code changes. Anyone expecting autocomplete-style completions won't find them, because inline code suggestions are among the features that Desktop doesn't offer.